Shoppers at a secondhand camera marketplace get a short condition summary from Claude beside each listing. The Ruby developer has been adding a time limit to every call by hand and keeps forgetting it in new code, where a stalled request can then wait far too long.

The Anthropic Ruby SDK accepts a default on the client itself, in seconds:

```ruby
anthropic = Anthropic::Client.new(timeout: 20)
```

Every request sent through this client now uses 20 seconds, replacing the 10 minutes that non-streaming requests get by default. A request that runs out of time raises `Anthropic::Errors::APITimeoutError`, and timed-out requests are retried by default.

The value also reaches streaming. Any stream from this client that lasts longer than 20 seconds is ended, so the developer should keep that in mind before reusing the client for a feature that streams long buying guides.